A sales lead with a $500 budget opens Claude Desktop and finds his cap listed as $5.00. Oksana, who built the company's LLM gateway, had copied the plain dollar figure `500` into the reply.

Claude Desktop reads spend amounts from the `extra_usage` object in the gateway's response to `GET /api/oauth/usage`. There, `monthly_limit` and `used_credits` are the amounts times 100, so `50000` is $500.00 and `27140` is $271.40. Oksana multiplies both values before sending them:

```json
"extra_usage": {
  "is_enabled": true,
  "monthly_limit": 50000,
  "used_credits": 27140,
  "utilization": 54,
  "currency": "USD"
}
```

The rule holds whatever the spend limit's period. A daily or weekly limit still goes in the field named `monthly_limit`, times 100. All five fields are required, and a missing or malformed one hides the spend limit from users.